People waiting for access want to know when it will arrive, so clear announcements of each phase help. Early users can benefit from office hours or a brief training session. Suggestions for improving the organization's design system need somewhere to go, which a feedback channel provides, and internal examples of creative work help foster creativity in others. Anthropic suggests these four practices to admins who roll out Claude Design in phases.